**Canceled my Claude subscription a while ago, promo still refused**

*So I had a paid Claude plan some time back, dropped it, and haven't paid since. Now I'd like to come back and I found a promotion, but I get "This promotion is not available for your account." I'm not subscribed to anything! What gives?*

Your earlier subscription is the reason. The error covers past paid subscribers as well as current ones, so having no active plan today doesn't make the account eligible. Claude coupons and promotions are generally reserved for users trying a paid plan for the first time, and a returning customer has already had that first time. Having been a paid Claude subscriber in the past is enough by itself to trigger the message.